**Does my issuer URL have to use the same hostname as my SPIFFE trust domain?**

*A colleague told me Claude API federation only works if the two line up. Ours is `spiffe://prod.example.com`, but the discovery service lives on another host.*

Your colleague is mistaken: the hostnames can differ. In Workload Identity Federation (WIF) with SPIFFE, the two values are independent and do separate jobs. The trust domain, such as `spiffe://prod.example.com`, scopes the `sub` claim, which holds the workload's SPIFFE ID in its JWT-SVID token. The issuer URL, such as `https://oidc-discovery.prod.example.com`, is the location Anthropic fetches signing keys from. The value that must equal your registered issuer URL is the token's `iss` claim, set in SPIRE through `jwt_issuer`.